**Stop agent** is a button on a subagent's card in the agent map of the Claude Code VS Code extension. It ends a nested subagent early, meaning a subagent that branches from another subagent. Click the nested subagent's row in the map, then click **Stop agent** on its card; a subagent that was waiting for it then continues. Nested subagents don't get the **Run in background** action, which appears only for subagents the main agent spawned.